**Passing clause extraction to a bulk-review tool**

High-volume clause extraction can be handed to a bulk-review tool such as Luminance or Kira when one is in use, with the tool's output quality-checked afterward. That check follows a trust level, which is set in a configuration under `~/.claude/plugins/config/`. The Claude marketplace listing for the Corporate Legal plugin assigns all three steps (detecting the tool, handing off the extraction and QAing the results) to the component named ai-tool-handoff.